**`schedule.upcoming_runs_at` and deployment scheduling limits**

`schedule.upcoming_runs_at` is a field in the response to `deployments.create`, the call that creates a scheduled Claude Managed Agents deployment. Checking it confirms that a cron expression fires when expected, and `deploy.py` in the Sentry triage quickstart (`anthropics/claude-quickstarts`) prints it. The quickstart's skill.md also states the scheduler's limits: runs may start up to 10 seconds late, granularity is per-minute, and an organization can have up to 1,000 deployments.